Priya is the only product lawyer at a software company, and she keeps hearing about releases the week they ship. She wants an early look at which upcoming ones will need her.

Launch Radar (`launch-radar`) is built for this job. It is a Claude Managed Agent template in Anthropic's GitHub repository anthropics/claude-for-legal. On a schedule, it scans the product team's launch tracker, which can be Jira, Linear or Asana, for launches that will likely need legal review in the next few weeks. It triages each launch against the product counsel's risk calibration, the record of which kinds of launch usually block, usually require work or are usually FYI. The output is a weekly radar memo that covers three things: what's coming, what needs legal attention, and what triggered a flag.